Who manages the rate limits on Claude requests made through a Google Cloud project depends on the offering. Google Cloud does so when the requests go to Agent Platform, meaning Claude Models on Google Cloud (Google managed). Anthropic does so when the requests go to the Claude API that it operates, meaning Claude Models on Google Cloud (Anthropic managed).